**`ZoomVideoSDKLiveStreamParams` and `ZoomVideoSDKShareOption`**

`ZoomVideoSDKLiveStreamParams` is the struct that configures live streaming in the Zoom Video SDK for Linux. It has three `const zchar_t*` fields: `streamUrl`, which is the RTMP URL, `streamKey`, the stream key, and `broadcastUrl`, the broadcast URL. For sharing, the SDK defines `ZoomVideoSDKShareOption`, a struct of two bools named `isWithDeviceAudio` and `isOptimizeForSharedVideo`.

```cpp
struct ZoomVideoSDKLiveStreamParams {
    const zchar_t* streamUrl;           // RTMP URL
    const zchar_t* streamKey;           // Stream key
    const zchar_t* broadcastUrl;        // Broadcast URL
};

struct ZoomVideoSDKShareOption {
    bool isWithDeviceAudio;
    bool isOptimizeForSharedVideo;
};
```